Help-desk tickets began reaching Dmitri on December 21, 2026: staff at his logistics company saw a notice in Claude Desktop that commands in chats and tasks may stop connecting to older servers. It puzzled him, because all of the company's servers were new.

That notice came from Claude Desktop v19.39161.1 (2026-12-17), which added the warning for third-party (3P) deployments, to be shown from December 21. Two conditions triggered it: the `coworkEgressAllowedHosts` setting lists hosts, and the organization doesn't use the Admin Console. Dmitri's deployment met both. The warning showed even if the servers were new, so its appearance was no evidence that his own hosts were outdated.

To cut the tickets, Dmitri can set `disableConfigDeprecationWarnings` to `true`. This hides the warning only until its last day, so staff may still see it then.